Jonas normally lets Claude Code edit files freely, and his settings say so. Today he is opening an unfamiliar codebase and wants Claude only to read and plan. His habit is to edit the settings file, work, and then try to remember to change it back.

A command-line flag removes that step. Claude Code's `--permission-mode` flag takes precedence over the `permissions.defaultMode` setting, which picks the mode for new sessions, and it does so for one session only:

```bash
claude --permission-mode plan
```

His saved `"acceptEdits"` value is untouched and applies again the next time he starts without the flag.

For the `bypassPermissions` mode, which runs everything without asking, `--dangerously-skip-permissions` is the equivalent flag and overrides the setting the same way. While `permissions.disableBypassPermissionsMode` is set, Claude Code ignores `--dangerously-skip-permissions` and opens the session in another mode.